`data-verify-*` attributes are the DOM contract of Verifiable React, the todo sample in anthropics/cwc-workshops. Every component emits them to describe its state, which makes the DOM the machine-readable surface of the app:

```html
<section data-verify-unit="TodoApp" data-verify-total="3"
         data-verify-done="1" data-verify-active="2" data-verify-filter="all">
```

Verifiers and agents read these attributes and not React internals, so the internals can be rewritten freely as long as the contract holds. The supporting code includes the `verifyAttrs()` helper and `src/verify/core/contract.ts`.